**I thought Claude Code kept itself up to date. On our Claude for Government devices, the version never changes. What are we supposed to do?**

The Claude for Government managed settings turn off background updates for the Claude Code command-line tool (in early access there), so new versions need a deliberate step. Administrators can distribute them through their software deployment tooling. Alternatively, users can update on their own. With the standard installer, they run this in a terminal:

```bash
claude update
```

Users who installed through a package manager update with that package manager instead.

The setup requires Claude Code 2.1.336 or later, which `claude --version` confirms. On the standard installer or an npm install, `claude doctor` run before sign-in reports auto-updates as disabled by `CLAUDE_CODE_DISABLE_NONESSENTIAL_TRAFFIC`.